**How big is Claude's connector directory? I'm trying to get a sense of scale before I submit anything.**

As of June 8, 2026, Anthropic said that the directory held over 300 third-party connectors, used by millions of people every day. Both figures are Anthropic's own and describe the directory on that date. Connectors are built on the Model Context Protocol (MCP). Anthropic gave the numbers in the announcement that let developers submit an MCP server to the directory directly in Claude and that introduced a public beta observability dashboard for published connectors. Among other measures, that dashboard shows a connector's directory rank over time.